A DevOps lead saved an API credential in his organization's Claude settings so that Claude could reach a ticketing service from Slack through the proxy his team hosts. The saved entry holds only a reference to a secret, so he assumes its use leaves nothing beyond the request log that ages out.

With Claude Tag and a self-hosted Agent Proxy, Anthropic can also keep a usage record for any request that uses a credential saved in the organization's settings, including one that holds only a secret reference. This record is separate from network events, the entries in the **Network events** export.

A usage record holds identifiers, such as the session's, the credential's, the member's account ID, and the Slack team, channel, and thread IDs. It also holds the credential's service type, Anthropic's decision, and a keyed hash of the host. It holds no path, headers, or body. Usage records don't follow the data retention period and have no set expiry.